A prospect with no prior relationship to the sender should get a professional, respectful, brief message that leads with the signal, meaning the observed activity or intent, and is direct about why the contact is happening now. Someone who came inbound, is on a trial or is active in the community should get a warm, helpful, collaborative one that starts from their activity and offers help. Both rules are rows of the tone table in the compose-outreach skill of the partner-built Common Room plugin.